**Q: Does the @ thing in Claude Code only take single files? I want it to look at a whole folder of components.**

It handles folders too: @-mentioning works on a directory in Claude Code. Type `@` followed by the directory path in your prompt and ask your question about its contents. For example:

```
@src/components/ which components are missing tests?
```

Pointing Claude Code at `@src/components/` and asking which components lack tests can surface ones you had overlooked. Anthropic's Claude Code champion kit uses this very case as a sample post, in which the question turned up two components the engineer had missed. It makes a good tip to share with teammates, since they can reuse it on their own directories.